**I copied a colleague's Kubernetes mail test and used `/usr/local/bin/cma-server` in our Docker Compose install of self-hosted Claude Managed Agents. Is that the path I should be using?**

That is the Kubernetes path. On Docker Compose, call the binary at `/opt/cma-server/bin/linux_amd64/cma-server`. The full mail test is:

```bash
docker compose exec cma-server /opt/cma-server/bin/linux_amd64/cma-server check-mail \
  -config /etc/cma-server/config.yaml -to user@example.com
```

The path includes the host's architecture, so on an Arm host you write `linux_arm64` in place of `linux_amd64`. The rest matches what your colleague ran: `check-mail` reads the settings file given by `-config`, sends a test email to the `-to` address, and reports whether the SMTP server accepted it. Replace `user@example.com`, and run it for each recipient.